**When do I stop an eval-based latency search on a Claude API workload? If we hit our target early, can I skip the rest?**

A measured latency-optimization search ends in one of four ways. The plan is done, with every lever measured and the sweep and combinations run. The latency target is met. The budget or time is down to what was held back. Or the search is called off. Hitting the target lets you stop searching, but it doesn't skip the closing stages. In the first three cases you still choose the two results, remove each kept change once and do the final re-run. If the search is called off, nothing more is billed and you report what stands.